"Will this pop up while I'm in the middle of something?" Tomás, a backend developer, asked his administrator after hearing that the company planned to collect feedback inside Claude. He spends long stretches in Claude Code and dislikes being interrupted.

In-app surveys for Claude Enterprise show members a short card at a natural break in their work. Where that break falls depends on the product a person is using. In chat, the card comes after a reply. In Cowork, it comes between tasks. In Claude Code, it comes after Claude finishes responding. For Tomás, this means that a survey shown in Claude Code would appear once Claude has finished its response. A colleague who works in chat would see the card after a reply, and one who uses Cowork would see it between tasks.